**Our gateway sits in front of several MCP servers and strips headers it doesn't know. Is dropping unfamiliar `Mcp-Param-` ones fine?**

No. In MCP Streamable HTTP (protocol version 2026-07-28), `Mcp-Param-{Name}` headers carry copies of tool parameters that a server annotated with `x-mcp-header`. An intermediate server that doesn't recognize one MUST forward it and otherwise ignore it, as the HTTP Semantics RFC requires. Stripping it would also break calls, since a server rejects a request whose body holds the value while the header is absent.

The rule differs for headers a server does recognize. If a recognized `Mcp-Param-{Name}` header contains invalid characters, the server MUST reject the request. Valid header values consist of visible ASCII, space and horizontal tab.